`claude_code_self_hosted_runner_sessions_completed_total`, `claude_code_self_hosted_runner_sessions_failed_total` and `claude_code_self_hosted_runner_sessions_interrupted_total` are the Prometheus counters for session endings on a Claude Code self-hosted runner, the process that executes cloud sessions on your hosts. Each is labeled by `client_platform`, the session's origin. The first counts sessions that ended cleanly, a category broader than a plain clean exit. The second counts sessions that ended in failure. The third counts sessions the runner terminated for an operational reason rather than a session outcome. Self-hosted environments are in public beta on Team and Enterprise plans.